**Q: I added my database server to the allowed domains in Claude Code, yet my database client still says `Could not resolve host`. `dig` fails too. Is the allowlist broken?**

The allowlist isn't the problem. In Claude Code's Bash sandbox, commands connect to allowed hosts through the sandbox network proxy, and plain `ssh`, `dig`, and most database drivers ignore that proxy. Their connections fail even for allowed hosts, with errors such as `Network is unreachable`, `Could not resolve host`, or `Operation not permitted`.

Add a pattern that matches the failing command to the `sandbox.excludedCommands` list. A matching command can run unsandboxed, with the same access to files and hosts that you have, so keep the pattern narrow and cover only the command you need.